One customer, one link: a platform whose customer holds the bucket sends that customer's Claude traffic through a workspace linked to nobody else. The bucket is attached there, along with the customer's key if they have one. The step deserves planning, because deleting the storage destination is no longer open to the platform after the workspace uses the bucket. This is how a customer-held bucket works in Enterprise Frontier Safeguards (EFS).